A farm co-op's crop-advice agent has a home-made spending guard: when a memory rebuild uses too many tokens, a script stops it and writes the token count to a ledger. The ledger figure comes out slightly below what the job shows a minute later.

The rebuild is a dream in Claude Managed Agents (research preview on the Claude API), a job that writes a new memory store from an old one and past sessions. Canceling sets the status to `canceled` immediately, but in-flight work can keep updating the `usage` fields for a few seconds. For the final count, poll until `usage` stops changing. In the Python SDK:

```python
client.beta.dreams.cancel(dream.id)
previous = None
while True:
    dream = client.beta.dreams.retrieve(dream.id)
    current = (dream.usage.input_tokens, dream.usage.output_tokens)
    if current == previous:
        break
    previous = current
    time.sleep(10)
```

Record the totals only after the loop exits.